Claude Code hook events are the moments in a session at which a user's custom shell command, a hook, can run. Anthropic's December 11, 2025 article on configuring hooks lists eight of them: PreToolUse, PermissionRequest, PostToolUse, PreCompact, SessionStart, Stop, SubagentStop and UserPromptSubmit. The article says that together they cover the full lifecycle of a session, from startup through tool execution to completion, with each one firing at a specific moment.